**Q: We already apply sensitivity labels in Microsoft 365. Can those be used to keep certain content away from Claude, or is user permission the only control?**

Labels can be used. With Claude's Microsoft 365 connector and work or school accounts, an organization can block content by sensitivity label, and this applies to both files and email.

Label blocking is an organization-level control that exists alongside delegated access. Delegated access means that Claude acts on a user's behalf and can read or change only what that user's Microsoft 365 account can already read or change. Blocking by sensitivity label gives the organization a second way to limit which files and email are available to Claude through the connector.